# Allow or block when no verdict arrives: a decision guide

With Inference hooks, a Claude Enterprise organization's AI security server approves or denies content before Claude processes it. Under both **Allow the request** and **Block the request**, with **Enforce verdicts** on, a deny verdict blocks the request. The two choices differ when the server fails, both in what users experience and in what the Activity Feed retains.

| Situation | **Allow the request** | **Block the request** |
| --- | --- | --- |
| One request gets no verdict | It proceeds uninspected and is recorded with a reason | The failure isn't recorded individually |
| Circuit breaker is tripped | Requests go uninspected | Users are blocked until the breaker resets |
| Per-request records during a trip | None | None |

The reason on a record of an uninspected request has three possible values:

- `endpoint_timeout`
- `endpoint_error`, for any other problem calling your server
- `internal_error`, for a failure on Anthropic's side

**Shadow mode**, in which a deny blocks nothing, doesn't record failed requests individually either.

The circuit breaker is what turns isolated failures into an organization-wide state. It trips on sustained webhook failures attributable to your server. From then on, enforcement has stopped, inspected requests no longer reach the server, and your **Failure handling** choice governs all of them.

Pick **Allow the request** when people should keep working through a server outage, and accept that traffic passes unchecked. Its per-request trail ends once the breaker trips, because the trip activity is the feed's only record of that window. Pick **Block the request** when stopping users is preferable to letting requests through without a verdict, and plan for an outage that lasts until the reset.

Neither choice gives you a recovery event: the breaker's automatic recovery goes unrecorded in every mode.